A web developer at a retail company is reading her own site's access logs. A colleague had Claude browse the staging pages during a Cowork task, directing it from his phone, and she expected the visits to show up from some distant server. Instead they match the colleague's office desktop.

That is how browsing in Cowork behaves on Team and Enterprise plans, whether Claude uses the browser built into the desktop app or Claude in Chrome. The traffic originates on the user's machine, the one where the desktop app runs. To anyone operating a website, it looks like visits from that device, and this stays true when the session is being steered from the web or from mobile.